A customer service manager sits in on the production meeting with one question: when something goes wrong on the floor, which promised delivery does it hurt?

In Anthropic's Claude for Manufacturing plugin, the `daily-production-report` skill lists exceptions of four kinds: late jobs, machines down, material shortages and quality holds. Each is stated with its impact on a commitment, because an exception with no stated consequence is not actionable. The commitment is read through the work order's `sales_order`.

Some plants' data holds no link from work order to sales order. In that case the skill tells Claude to say once, with the count it affects, *"commitment impact not traceable: no work order to sales order link in the ERP"*. Claude is told never to infer the order from part and customer, so the manager gets a stated gap instead of a guessed order.